Declaring outright that an upload is named `contract.pdf` and has the type `application/pdf` takes three values in order: the name, the content and the type. In Python, with Anthropic SDK 0.124.0 or later, a Claude Files API upload of that kind looks like this:

```python
import anthropic

client = anthropic.Anthropic()
contract = client.files.upload(
    file=("contract.pdf", open("contract.pdf", "rb"), "application/pdf"),
)
```

This is the tuple form of the `file` argument, `(filename, content, content_type)`. The same argument will also take just an open binary file object.